Two kinds of caller manage the Claude Console organization of a solar-panel quoting service: an engineer who types commands by hand, and a nightly pipeline on a platform that has its own identity provider. Both currently read a key from a shared file.

A token with the `org:admin` scope suits each of them. It is short-lived, acts as a person or a service account, and reaches the whole organization.

The engineer gets one by signing in with the latest version of the `ant` CLI and the `org:admin` scope, which requires the admin role. The pipeline uses Workload Identity Federation: an admin creates a federation rule that grants the `org:admin` scope.

A Console Admin API key remains the fit for an automated job with no identity provider, or for a tool that takes only a key.